**Saw a Claude API response where both `category` and `explanation` were `null`. Should I wait for them to fill in before calling it a refusal?**

Don't wait, because those nulls are final. When a refusal doesn't correspond to any named category, both fields of the `stop_details` object stay `null`. They aren't placeholders for values that arrive later.

This is one reason why neither field works as a detector. `content` is no better: it's empty if the refusal came before any output and partly filled if it came midway. The signal to test is the stop reason on an HTTP 200 response:

```json
"stop_reason": "refusal"
```

If that value is there, handle the response as refused, whatever `category`, `explanation`, and `content` hold.